**Q: How long does a short-term API key for Claude Platform on AWS last? I asked for 8 hours and it stopped working much sooner.**

The duration you request is only one of three limits. A short-term API key, the alternative to SigV4 request signing that you mint with a token-generator package, lives for whichever of these is shortest:

- the duration you requested
- the expiry of the underlying credential
- 12 hours

An 8-hour request is within the 12-hour cap, so look at the underlying credential. If it had 1 hour left when you minted the key, the key lasts 1 hour. The cap works the same way from the other side: asking for 24 hours yields at most 12.